Real-time updates, lower latency and bi-directional communication are the gains the plugin-dev toolkit lists for moving a Claude Code plugin's Model Context Protocol (MCP) server from HTTP to WebSocket. The before and after entries, with example URLs, look like this:

```json
{ "api": { "type": "http", "url": "https://api.example.com/mcp" } }
```

```json
{ "realtime": { "type": "ws", "url": "wss://api.example.com/ws" } }
```

Turning a local server into a hosted one is the other migration, from stdio to SSE (Server-Sent Events). The server must be deployed, and its `command`/`args` entry gives way to `"type": "sse"` plus a `url`.